Several HTTP clients or several JSON parsers in one codebase add attack surface without adding function, and Anthropic says most large codebases collect this kind of overlap. The fix it proposes typically takes one hour: give a frontier model the lockfile, then ask it to identify overlapping dependencies and describe what a migration would involve. The "Zero Trust for AI Agents" guide lists this step under the heading "Audit your dependency tree for redundancy."